**After compacting, I need to restore a rule from an earlier mid-conversation system message. Where exactly do I put it, and is sending it once enough?**

Send it as a `role: "system"` message directly after your next new `user` turn, then leave it in your history on every later request. On-demand compaction on the Claude API (beta header `compact-2026-09-04`) summarizes system messages in the compacted range, so their instructions and any per-message effort level lapse unless you restate them.

The order in `messages` becomes the `compaction` block, the new `user` turn, then the restated system message. Don't drop it after one request. This placement covers the basic case, where the block replaces the earlier messages. Keeping turns after the block has separate placement guidance.